**Q: I've been making Lenses for a while, and a lot of my time goes to hunting down packages and looking up how things should be done. Does the Lens Studio plugin for Claude handle any of that?**

Both jobs appear among the key features in the plugin's Claude marketplace listing. The Lens Studio AI extension can search libraries for packages, music, and assets, and it can install them as well. Install Lens Studio Package is one of the tools the listing names. For the lookup side, the listing says the extension can query Lens Studio's knowledge base for help and best practices. It needs an active Lens Studio session to connect properly, with version 5.15 or later launched before you install it.